**A teammate says PHP drops thinking blocks from a fallback turn like Go does. True?**

Your teammate is mixing up SDKs. The Claude PHP SDK's `RefusalFallbackMiddleware` (beta) removes `fallback` blocks, which mark a handover between models, from the history. Beyond that, in a turn containing a `fallback` block it removes just one kind of block, unanswered `tool_use`, and it does so only when the request is streaming.

The rest is up to you. The Go, C#, and Java middleware drop thinking blocks, `connector_text`, every `tool_use`, and each `server_tool_use` lacking a result when they precede the last `fallback` block. In PHP, your code has to leave out whichever of those the middleware doesn't.